It isn't always clear whether a Claude API product should have user profiles, which identify individual customers' requests to Anthropic. Anthropic may not have said that the platform needs them, or one part of the product may be hard to judge. Where the outside people using the product have no way to prompt or direct the model, ask before creating even one profile. These questions go to the Anthropic account team; in the unclear cases, a platform without one asks Anthropic support.